A computer science student has a resized capture in hand and wants to know what the request looks like that asks Claude to press a button in it. The usage example in Anthropic's computer use best practices article (May 13, 2026) calls `client.beta.messages.create` with `model="claude-sonnet-4-6"` and `betas=["computer-use-2025-11-24"]`, and declares a tool of type `computer_20251124` named `computer`. The tool's `display_width_px` and `display_height_px` take the resized screenshot's dimensions; a mismatch offsets every click. The text instruction goes before the image, which lets the model know what it is looking for and improves click accuracy. Here `b64` is the base64 PNG, and `display_w` and `display_h` are its size.

```python
import anthropic

client = anthropic.Anthropic()

response = client.beta.messages.create(
    model="claude-sonnet-4-6",
    max_tokens=4096,
    betas=["computer-use-2025-11-24"],
    messages=[{
        "role": "user",
        "content": [
            {"type": "text", "text": "Click on the Submit button"},
            {"type": "image", "source": {"type": "base64", "media_type": "image/png", "data": b64}},
        ]
    }],
    tools=[{
        "type": "computer_20251124",
        "name": "computer",
        "display_width_px": display_w,
        "display_height_px": display_h,
    }],
)
```